An integration developer is reviewing what gets sent to TRES Finance when a colleague closes a mismatch between ledger and on-chain balances with a single entry. She needs the exact argument list and types.

The `tres-recon-gaps` skill in the TRES Finance plugin for Claude Code calls that entry a one-time plug and creates it with the `createPlug` GraphQL mutation. All nine arguments are required, as the `!` after each type shows:

```graphql
mutation CreatePlug(
  $hash: String!
  $platform: Platform!
  $timestamp: DateTime!
  $belongsToId: ID!
  $assetId: ID!
  $assetIdentifier: String!
  $amount: Float!
  $direction: Direction!
  $thirdPartyIdentifier: String!
) {
  createPlug(
    hash: $hash
    platform: $platform
    timestamp: $timestamp
    belongsToId: $belongsToId
    assetId: $assetId
    assetIdentifier: $assetIdentifier
    amount: $amount
    direction: $direction
    thirdPartyIdentifier: $thirdPartyIdentifier
  ) {
    transaction { id identifier platform timestamp }
  }
}
```

Two arguments are typed `ID!`, namely `belongsToId` and `assetId`, while `hash`, `assetIdentifier` and `thirdPartyIdentifier` are `String!`. The amount is a `Float!`, and the timestamp is a `DateTime!`. From the result, the skill selects the transaction's `id`, `identifier`, `platform` and `timestamp`.